"You now have an Enterprise seat, please switch over," said the message from IT. Mei, a mobile developer who has always used Claude Code through her company's Claude Console organization, wants to know what to type.

Developers authenticated against the Console organization have to re-authenticate Claude Code against the Claude Enterprise organization. After removing leftover Console credentials such as `ANTHROPIC_API_KEY`, which would silently take precedence over the new login, Mei follows these steps:

1. In the terminal, run `claude`, then run `/login` to switch authentication method.
2. Select "Claude account with subscription" as the login method.
3. Choose the Claude Enterprise organization, not the Console org or a personal account.
4. Authorize, return to the terminal, and run `/status`.

The `/status` output should show the Enterprise organization, which confirms the switch. Her CLI session history is stored locally, so it needs no migration.